**We put our own `git` wrapper in front of git on a Claude Code self-hosted runner. What does it have to permit in 2.1.348, and is there any new monitoring?**

Claude Code 2.1.348 made a breaking change to what git reads without workspace trust need from your wrapper. It must allow `--exec-path`, `rev-parse` and `config`, and it must pass on `PATH` and the `GIT_*` variables.

For monitoring, the release added orchestrator metrics to the self-hosted runner. They show when every `spawn-runner` hook slot is busy, and they show failures that could not be reported to Anthropic.